Leo has finished a change and wants help getting it through review, but he is a developer without admin rights and can't enable anything for his organization.

He can run this command in Claude Code, Anthropic's tool that helps developers write code, on a change he has made:

```
/ship
```

Claude reviews the change and works on feedback and failing checks to help get it ready to merge. What can actually merge depends on Leo's permissions and on his repository's branch rules.

This route covers his own pull requests. If his teammates want the same thing under one policy, an admin can turn on Claude Ship, Anthropic's product that helps automate pull requests on GitHub.